"How Anthropic enables self-service data analytics with Claude" is a June 3, 2026 article by Anthropic's data team: Josh Cherry, Clement Peng, Johanne Jiao, Justin Leder and Chen Chang. It names what the authors call by far the most common failure of analytics agents, which are LLM agents that answer business questions from a data warehouse. The agent cannot map a concept such as "revenue for product X" to the single correct table, column and metric definition. The usual cause, according to the authors, is that several plausible candidates exist with subtly different implementations.